The ebook-lead-magnet-builder skill, included in the Email List Growth - Automations.app plugin, chooses and drafts a lead magnet, which is an item offered to encourage an email signup. Despite its name, it is not limited to ebooks: checklists, templates, calculators, swipe files and mini email courses are also listed formats. It plans signup and delivery too.